**Q: `last_sync_read_sha` on our GitHub marketplace matches my latest commit. That proves the commit's content was accepted, yes?**

It proves only that the commit was read. In the Claude API's beta Plugins API for Claude Enterprise organizations, `last_sync_read_sha` is the commit read by the last synchronization attempt that reached the repository, whether or not the content was accepted afterward. Check `sync_status` on the same marketplace object for the outcome.

An attempt that ends in `failed_auth` or `failed_transient` doesn't change the field, so the SHA can come from an earlier attempt. The field is null in two cases: before any attempt has read the repository, and for a marketplace that isn't synchronized from a repository. Both fields are returned by `GET /v1/organizations/plugin_marketplaces`.